**I always figured malformed tool calls were random noise you just live with. Can they be reduced on the Claude API?**

They usually have a cause: an invalid call most often means that Claude didn't have enough information to use the tool. While you're developing, expand the `description` values in your tool definitions to cover what the tool does, when to use it and what each parameter means. To make each completed call match the tool's `input_schema` (the JSON Schema of its parameters), turn on strict tool use by adding `"strict": true` to the definition:

```json
{
  "name": "get_stock_price",
  "description": "Retrieves the current stock price in USD for a ticker symbol on a major US exchange.",
  "strict": true,
  "input_schema": {
    "type": "object",
    "properties": { "ticker": { "type": "string" } },
    "required": ["ticker"]
  }
}
```